**`disableWslSessions` in Claude Desktop**

`disableWslSessions` is the Claude Desktop configuration key that governs sessions in Windows Subsystem for Linux (WSL). On a device that has a Claude Desktop profile or policy, the app refuses WSL sessions unless machine policy (`HKLM`) sets `disableWslSessions` to `false`. The location of the value matters: Claude Desktop ignores a per-user `false`. The refusal applies even when the policy leaves the local configuration in place.